**Q: My older Elasticsearch scripts wrap everything in `body={...}`. Should I do the same when adapting the Cookbook's Contextual BM25 code?**

Leave `body=` out. The Contextual BM25 code (keyword search over chunks and their generated context) in the Claude Cookbook guide "Enhancing RAG with contextual retrieval" (September 13, 2024) hands each piece to the Elasticsearch Python client as its own keyword argument. Index creation takes `settings` and `mappings` separately and runs only when `indices.exists` reports that the index is missing. Searching takes `query` and `size` directly:

```python
if not self.es_client.indices.exists(index=self.index_name):
    self.es_client.indices.create(
        index=self.index_name,
        settings=index_settings["settings"],
        mappings=index_settings["mappings"],
    )

response = self.es_client.search(
    index=self.index_name,
    query={
        "multi_match": {
            "query": query,
            "fields": ["content", "contextualized_content"],
        }
    },
    size=k,
)
```

Because of the existence check, an index that is already there is not created again.